**Worked example: from a command to a preview table**

Suppose a user of the partner-built Apollo plugin for Claude Code and Cowork types one of the sample commands for its user-invocable `sequence-load` skill, which takes targeting criteria and a sequence name:

```
/apollo:sequence-load add 20 VP Sales at SaaS companies to my "Q1 Outbound" sequence
```

**Parsing.** The skill turns plain-language criteria into Apollo search parameters. Job titles go to `person_titles`, so "VP Sales" belongs there. Industry keywords go to `q_organization_keyword_tags`, which covers "SaaS". This request names no company size or place, but those would map to `organization_num_employees_ranges` and to `person_locations` or `organization_locations`, while seniority levels map to `person_seniorities`.

**Sequence and volume.** The sequence name is the text after "to", "into" or "→", which here yields "Q1 Outbound". The volume is 20. Had the user written the other sample, `/apollo:sequence-load SDR managers at fintech startups → Cold Outreach v2`, no count would be present and the skill would add 10 contacts.

**Search.** Once the sequence and sending account are settled, the skill calls `mcp__claude_ai_Apollo_MCP__apollo_mixed_people_api_search` with the criteria and sets `per_page` to the requested volume, 20 in this case. Candidates are presented in a numbered preview with these columns:

```
| # | Name | Title | Company | Location |
```

**Confirmation.** The skill's question template is "Add these [N] contacts to [Sequence Name]? This will consume [N] Apollo credits for enrichment." If the search returns 20 candidates, N is 20 and the sequence name is Q1 Outbound. Claude is told to wait for the user to confirm before enriching anyone.